Some carriers answer a freight broker's rate request in seconds, and one occasionally never answers. The broker's agent asks for rates through a custom tool, and a hung request leaves that piece of work open all afternoon.

With async tools in Claude Managed Agents (beta, header `managed-agents-2026-04-01`), the client sets its own time limit for each call that its code answers. The broker might choose two minutes for rate lookups. When the limit is reached, or when a user asks to cancel, the client stops the work in its code and sends a `user.custom_tool_result` event with `is_error` set to `true`, saying that the call was stopped and whether the outcome is known. A call still waiting for confirmation is denied instead. The agent might request the rate again, so repeats must be safe.